**Q: I've been writing briefs for twenty years and I'm wary of generic drafts. What does the litigation-legal plugin do with the brief it asks me to share during setup?**

In Part C of the firm-associate path, the `/cold-start-interview` skill in Anthropic's claude-for-legal litigation-legal plugin asks for two seed documents: the case theory memo, if one exists, and a prior brief in house style from any case. From the brief, Claude extracts citation format (Bluebook, ALWD or local rules), section structure, heading conventions, tone (aggressive or measured) and length norms. What it extracts feeds `/brief-section-drafter`, so future brief sections are drafted in your citation format, heading structure and tone rather than a generic template.